**Q: What we're building with Claude is hardly novel; plenty of teams must have shipped the same sort of thing. Where does Anthropic cover common scenarios in enough depth for a real launch?**

That is the role of the use case guides. They are in-depth production guides for building common use cases with Claude, and their overview page is https://platform.claude.com/docs/en/about-claude/use-case-guides/overview. Start at that overview and check whether your scenario is covered.

Among the Claude Platform learning resources, these guides are the ones described as production guides. The others have different jobs: the courses teach step by step, the Claude Cookbook supplies replicable code samples and implementations, the Quickstarts are deployable applications, and the Glossary collects key terms and concepts.